The browser use tool and the computer use tool let Claude operate software interfaces on Claude Platform. With the browser use tool, Claude navigates, reads and interacts with webpages in your own browser environment. With the computer use tool, Claude has screenshot, mouse and keyboard control of a desktop environment. The browser and computer use SDK toolsets are classes in the Python and TypeScript SDKs that connect either tool to a browser or desktop you supply.